A chess commentary service built on the Claude API publishes a short remark after each move. Its developer wants to know how much of the output spend is Claude reasoning before it answers, and has been subtracting a rough count of the visible text from the total output tokens.

The response can report this number itself. Where a response carries it, `usage.output_tokens_details.thinking_tokens` meters thinking spend directly, so the homemade subtraction is unnecessary:

```python
thinking = response.usage.output_tokens_details.thinking_tokens
```

Not every response includes the field, so the Python logging code should handle its absence instead of assuming it. Totalled over a representative day, the values show what share of output spend is thinking. That matters because a default that runs thinking when nothing was set is a hidden output-token line item, and default effort differs by model, so an unset `effort` can run a level higher or lower after a model change.